**I'm new to this and need to show my team how competing companies stack up. I think the AdisInsight connector can draw charts too, not only look things up. Did I understand that correctly?**

You did. The AdisInsight connector for Claude lets you analyze competitive landscapes by company portfolios, and it can generate interactive charts. Its Claude marketplace listing names two things those charts visualize: pipeline distributions and trial landscapes. The connector, which is powered by Springer Nature, includes a `generate_chart` tool, along with two company search tools named `search_drug_companies` and `search_trial_companies`.